**The fixed 0.13 seconds in the Claude Cookbooks latency timings**

A fixed 0.13 seconds per model call stands in for the network in the Claude Cookbooks latency optimization files `sweep.jsonl` and `baseline.jsonl`, whose timings come from the service itself. Added to the service's timing of each request, after removing a step that only the test harness adds, it yields `secs` and `call_secs`. Added to the service's time to its first generated token, which may be a thinking token, it yields `call_first_token_secs`.